**Can I see model, speed and effort per request?**

*Q: Want to chart Claude Code requests by model and effort level. Some spans have no `effort`. Why?*

The `claude_code.llm_request` span in the tracing beta has what you need. `model` is the model identifier, repeated as `gen_ai.request.model` for the OpenTelemetry GenAI convention. `speed` is `fast` or `normal`. `llm_request.context` is `interaction`, `tool`, or `standalone`, depending on the parent span.

`effort` holds the effort level applied to the request: `low`, `medium`, `high`, `xhigh`, or `max`. It can be missing for two reasons. The attribute requires Claude Code v2.1.274 or later, and even there it is absent when Claude Code sends no effort level, for example on a model that doesn't support effort.